**I only pass `option.WithProfile` in Go, plus the defaults from `anthropic.DefaultClientOptions()`. Why does it behave as if I gave it two credentials?**

The defaults are supplying the second one. In the Anthropic Go SDK v2 (API version `2026-10-21`), `anthropic.NewClient` applies `anthropic.DefaultClientOptions()` itself. When you also pass that function's result, the credential it found in the environment, such as `ANTHROPIC_API_KEY`, is treated as one you passed. Together with your profile that makes two, which is an error, and since `NewClient` returns no error, each request fails with it. Remove the defaults from the call:

```go
client := anthropic.NewClient(option.WithProfile("work"))
```